**Q: My understanding is that ABC Legal doesn't usually let a new agent act on its own right away. Is that true, and what changes it?**

That's true. Most of ABC Legal's Claude Managed Agents start with a human in the loop, making a recommendation that a person reviews before anything is acted on. The recommendation is either stored in the job and shown in a banner to accept or reject, or posted to a Slack channel for thread replies. Those responses build a labeled dataset of good and bad calls. It feeds the harvester-tuner loop, which turns feedback into proposed prompt and config changes, and lets the team write evals and benchmark agents across frontier models. Once an agent proves as good as or better than humans on that specific task, it shifts into automation mode, staying under the same measurement framework afterward.